A graduate student writing a thesis on comparative law needs more than lists of titles, and he asks which tools would let Claude get at the documents themselves. Lawstronaut, a Claude marketplace plugin, connects Claude to the Lawstronaut MCP, a Model Context Protocol server for legal data. Besides ten tools whose names start with `list_`, such as `list_documents`, the server provides five more:

```
get_document_text
get_markdown
get_document_with_version
get_source_url
horizon_scan
```

Four of these begin with `get_`, and their names refer to document text, Markdown, a document with its version, and a source URL. The fifth is `horizon_scan`. That makes fifteen tools in total on the plugin's page. For his citations, the relevant claim in Lawstronaut's listing is that every result is traceable back to its official source.